**Q: I've just been asked to hook our company's Claude instance up to our security vendor, and I have no idea where to begin. Where does Anthropic send customers for this?**

Anthropic directs Claude customers to two resources for connecting a Claude instance to a supported security or compliance partner platform. One is the Help Center, which also holds the full list of partner integrations. The other is the Compliance API documentation for Claude Enterprise and the Claude Platform. The Claude Compliance API powers these integrations by giving security and compliance teams programmatic access to conversation content and activity events. This guidance comes from Anthropic's May 21, 2026 announcement of the integrations.